Two questions sit unanswered in a launch plan at an online ticket marketplace: which customers can be signed up, and how many user profiles will the integration need? The company intends to offer Enterprise Frontier Safeguards (EFS) on Claude Platform for a checkout fraud check and for a coding assistant aimed at venue developers.

Both answers depend on each offering's classification. An offering is promptable when the company's own customers (end customers) send open-ended instructions and get open-ended output, and non-promptable when instructions, output, or both are reliably limited. The classification determines which end customers may be served and how many user profiles are required. With EFS on Claude Platform, the promptable coding assistant is restricted to eligible end customers, while the non-promptable fraud check can serve others as well. The EFS rules appear under "Requirements for promptable and non-promptable offerings."